**Does signing in with Claude come with its own separate error vocabulary that I need to learn?**

Mostly no. Signing in with Claude (beta) uses the same OAuth protocol errors as Linked billing, leaving out those that concern billing. Certain cases have sign-in-specific handling, and for sign-in requests those rules win:

- `access_denied` on the redirect: say that the sign-in didn't complete and offer another login.
- `invalid_grant` on a refresh: sign the person in again.
- `invalid_scope` on a refresh: omit `scope` or send only approved scopes.
- `invalid_client` on a refresh: check the client assertion and the app's **Offline access** setting.
- `unauthorized_client`: the handling depends on whether it came from a code exchange or the revocation endpoint.

A malformed standard authorization request shows an error page with no redirect.